**My RAG pipeline uses embeddings for retrieval. Isn't that enough? I assumed semantic search always finds the best chunks.**

It doesn't always. In a retrieval-augmented generation (RAG) pipeline, semantic search matches on meaning rather than on exact text. A query that depends on one precise term can therefore come back with chunks that are close in meaning yet lack the term, while the chunks that contain it are missed.

Anthropic's Claude with Google Cloud's Vertex AI course raises this as a limit you discover quickly when building RAG. Its remedy is to keep semantic search and add lexical search, which is classic text search for exact term matches, using the BM25 algorithm.